**Side effects of fixing a mid-conversation `wait` name conflict**

Expect lost prompt cache from the edited spot onward, and possibly a failed prefix check on thinking blocks that come later, when resolving a mid-conversation clash between a custom `wait` tool and the async wait tool in the Claude Messages API. Conversations on a message thread also need a replay through a new create request. The cache and prefix check effects arise when the change touches an already sent `system` message, the one whose `tool_addition` block defined the custom tool.